To begin building or updating a business site with WeInc's Claude plugin, a user can pick one of four suggested opening prompts. "Change my website" concerns an existing site, and the other three read "Put my business online", "Make me a website" and "Website in seconds". All four appear as starters in the Claude marketplace listing for Instant Website by WeInc.